**Three recurring chores and the course that addresses them**

Re-explaining a research project to Claude, keeping up with new papers and judging whether a newly released model helps are three jobs a scientist can set up tools for. A workspace stocked with knowledge of the research handles the first. A weekly reporting agent that locates new papers in the field covers the second, and a benchmark of five tasks answers the third. All three are built during the Claude Academy course AI Fluency for Scientists, which is in beta.